# Admin checklist for the first day on Claude Enterprise

Use this list after a Claude Team organization has migrated to the Enterprise plan, whether through the self-serve flow or the sales-assisted one.

- [ ] **Confirm that every user has the correct seat.** Migration doesn't always map people to seat tiers automatically, so some may be listed as "No seat assigned." Those users can't access Claude until an admin fixes the assignment. Look carefully at the members who use Claude the most.

- [ ] **Compare capabilities with what the team expects.** Enterprise defaults can differ from Team defaults. The following are off by default on Enterprise plans: Claude in Chrome; code execution and file creation; standalone Claude Design at claude.ai/design; Claude Design, Claude Slides and Claude Docs, under Organization settings > Artifacts; and Skills. Skill creation and Skill sharing, both public and within the organization, depend on Skills and are therefore off too.

- [ ] **Go through per-user spend limits.** They appear in Organization settings > Usage. Review them for all members, and clear or adjust the ones that no longer make sense for the Enterprise configuration.

- [ ] **Set up role-based permissions.** Once the organization is on Enterprise, an Owner or Primary Owner can configure custom roles, groups and group spend limits.